A plant nursery fills catalog cards from supplier sheets, showing a "see source" link beside each attribute. Occasionally the page crashes because `watering` is absent, and sometimes a value appears with a link that leads nowhere.

The nursery uses citations in the Claude API, prompting for one "field: value" line per field and parsing the result. The API promises neither that each field gets a value nor that each value gets a citation. Validation is therefore the last parsing step: confirm that every expected field has a value and one citation or more. In this Python, `record` is the app's own dictionary of parsed lines:

```python
expected = ["sunlight", "watering"]
incomplete = [
    name for name in expected
    if name not in record
    or not record[name]["value"]
    or not record[name]["citations"]
]
```

The app can then hold back the fields in `incomplete`. Citations that do come back are guaranteed to point validly into the provided documents.